An energy company runs a sync job that pushes Claude's Slack channel configuration from a repository. Occasionally a request fails with `409`, around the times when the organization owner is editing the same channel in claude.ai.

The Claude Tag API (beta, Claude Enterprise organizations only) can return a `409` conflict error when another change is made while a settings request is running. This applies to the `settings` object sent with Update Slack Channel, Update Slack Workspace or Set Up Slack Channel. The error usually means that the API stored no setting from the request.

Because that is the usual outcome and not a guarantee, the sync job shouldn't mark the change as either applied or lost on the status code alone. It can read the channel's settings again and resend whatever still differs from the repository.